An engineer at a water utility worries about attacks on computers that control physical equipment, and wonders whether AI security efforts cover more than ordinary software. Anthropic's cybersecurity solutions page says that, to defend mission-critical systems, it partners with the organizations responsible for the world's most critical software and infrastructure. It gives two examples that mark the range. One is Project Glasswing's work hardening systemically important code; Glasswing partners maintain critical infrastructure or software the world depends on, where a successful attack would be catastrophic. The other is Anthropic's research with Pacific Northwest National Laboratory (PNNL) on defending cyber-physical systems, in which computing and physical processes are joined. The PNNL research is the example closest to the engineer's concern.